`claude_chat_tags_updated` is an activity in the Claude Compliance API feed (`GET /v1/compliance/activities`) that records a change to the tags on a chat. `claude_chat_id` identifies the chat, for example "claude_chat_01HX...". Two optional arrays of strings describe the change. `set_claude_project_tag_key_ids` lists the tagged IDs of the tag keys whose value on the chat was set or changed. `removed_claude_project_tag_key_ids` lists the tagged IDs of the tag keys whose value was removed from the chat.